**Caching a prompt without tagging any content block**

To have the Claude API cache a prompt while every content block stays untagged, a developer adds one field to the request itself:

```json
"cache_control": {"type": "ephemeral"}
```

As written, it yields an entry that lives for 5 minutes, and adding `ttl: "1h"` extends that to an hour. Of the 4 cache breakpoints allowed per request, one is now spent, leaving three for block-level markers. This top-level form of `cache_control` is called automatic caching, and it works only on models and platforms that support it.